# CloudFormation and Terraform side by side: revoking access to an EFS bucket

Anthropic reaches a customer-owned Amazon S3 bucket through IAM roles, so ending its access under Enterprise Frontier Safeguards (EFS, beta on Claude Platform) means removing those roles with the tool that made them. This is the last step of retiring a bucket, done after its External Storage (Anthropic's record of the bucket) has been deleted.

| | CloudFormation | Terraform |
| --- | --- | --- |
| Action | Delete the bucket's stack | Run the removal command from the Terraform file's header, in that file's folder, with the setup region and values |
| What to find or check | Stack name from the deploy command: `anthropic-storage-<RoleDigest>`, or `anthropic-storage-<organization ID>` with fixed role names | Every planned resource is an `aws_iam_role` or `aws_iam_role_policy` before typing `yes` |
| What survives | The bucket and its key | The data, since only roles and their policies go |
| Running the tool again | Redeploying the template doesn't restore access | A later apply creates the roles again |

Terraform prints warnings about `-target` during the removal, and they are expected. A plain `terraform destroy` without `-target` fails and destroys nothing, because `prevent_destroy` is set on the key, the bucket, its settings, and its bucket policy. Teams that used their own tooling delete the bucket's IAM roles directly.

Whichever tool is used, Sealed Safety Data stays in the bucket until it's deleted, and lifecycle rules keep expiring any Transcripts and Safety Cases until the rules change.

**Warning:** with the roles gone, the bucket must not be selected for a workspace until they're back. On Claude Platform on AWS, or with fixed role names, Anthropic skips the pre-save check on a **Draining** bucket, so a save can succeed although Anthropic can't write. CloudFormation users contact their Anthropic account team before selecting the bucket.